**Stream Events on Amazon Bedrock: the complete curl command**

Stream Events, a beta endpoint of Claude Managed Agents on Amazon Bedrock, returns a session's events as server-sent events. The full curl command combines the regional URL, two Anthropic headers, AWS Signature Version 4 signing, the AWS key pair and the session token header. It reads five shell variables: `AWS_REGION`, `SESSION_ID`, `AWS_ACCESS_KEY_ID`, `AWS_SECRET_ACCESS_KEY` and `AWS_SESSION_TOKEN`.

```bash
curl https://bedrock.$AWS_REGION.amazonaws.com/anthropic/v1/sessions/$SESSION_ID/events/stream \
    -H 'anthropic-version: 2026-10-21' \
    -H 'anthropic-beta: managed-agents-2026-04-01' \
    --aws-sigv4 "aws:amz:$AWS_REGION:bedrock" \
    --user "$AWS_ACCESS_KEY_ID:$AWS_SECRET_ACCESS_KEY" \
    -H "x-amz-security-token: $AWS_SESSION_TOKEN"
```